**An up-to-date app that still reads outside the project**

Henrik, a systems administrator at a shipping company, restricted what Claude may read beyond a project's folders. On one workstation the restriction has no effect, although the app there is recent enough.

Two versions matter for `blockReadsOutsideWorkingDirectories`, the key that limits reads outside a Code session's folder and allowed roots. The key requires Claude Desktop 1.46388.1 or later. The block itself takes effect only in sessions that run Claude Code v2.1.257 or later.

A recent app can still end up on an old engine. If Claude Desktop cannot install its current Claude Code engine, and a session runs an engine older than v2.1.257 that remains on the device, that session runs without the block. The app logs a warning in that case, so Henrik looks for that warning on the workstation.